The Safety Cases API matters for Claude Platform workspaces that use Enterprise Frontier Safeguards (in beta) with no bucket under **Safety Case and Transcript storage**. That setting, which sets where Anthropic sends Safety Cases and readable prompt and response copies, is optional on Claude Platform. With no bucket selected, your team gets Safety Cases only if your organization has access to the Safety Cases API.